**I've used AI chat daily for ages. Isn't "working agentically" just a fancier name for the same thing?**

Claude Academy's AI Fluency for Scientists (beta) course treats them as different ways of working. In a chat, each step is directed by you, so the time savings last only as long as you are present. Working agentically means you hand over a whole workflow, and it includes knowing whether the result can be trusted. The course's unit on this leaves you with a tested skill (written instructions Claude opens when a job matches them) that does part of your work your way, plus an agent that reports on your field weekly.